**Which languages ship a ready-made worker for self-hosted environments in Claude Managed Agents? And who moves memory files in and out of the sandbox?**

Prebuilt self-hosted workers come with the Python, TypeScript and Go SDKs, and with the `ant` CLI. A worker of this kind claims sessions from your self-hosted environment and runs their tool calls.

Memory is your worker's job too. A memory store is a collection of text documents that an agent reads and writes so that information persists across sessions. When a session uses a self-hosted sandbox, your worker downloads the memory store into that sandbox and syncs it back to the store.